**I assumed that listing a tunnel's certificates returned all of them, but the archived ones are missing from my results. What happened to them?**

They are filtered out by default. The Admin API's beta endpoint List Tunnel Certificates, `GET /v1/organizations/tunnels/{tunnel_id}/certificates`, excludes archived certificates unless you ask for them. The switch is the optional boolean query parameter `include_archived`, whose default is `false`. Set it to `true` and the archived certificates of the MCP tunnel appear in the results:

```
GET /v1/organizations/tunnels/{tunnel_id}/certificates?include_archived=true
```

Note that this endpoint is deprecated in favor of `/v1/tunnels` on the Claude API and will be removed after a migration window.